Can self-hosting ever change the HIPAA status of Claude Managed Agents? No exception is stated: the beta product, on the Claude API and Claude Platform on AWS, is not HIPAA eligible, and every sub-feature is included. Self-hosting does figure in a different status, zero data retention (ZDR), for which Managed Agents is likewise not eligible. The carve-out there, limited to retention, is for self-hosted Managed Agents under Legacy ZDR.